# A constructor with no room for settings

A veterinary clinic's agent reorders pet food through a browser. Its driver class accepts one argument, the browser wrapper. Now the developer wants to restrict which addresses Claude may open and has nowhere to pass the rule.

With the browser toolset class (beta, Python and TypeScript SDKs), the SDK runs the checks you configure, such as the URL policy for `navigate`. Your constructor accepts these options and forwards them to the base class, `BetaAbstractBrowserToolset20260801`. Here `backend` is your own automation wrapper.

```python
def __init__(self, backend, **options):
    super().__init__(**options)
    self.backend = backend
```

In TypeScript, the options type omits `browserState`, the required state report, which the driver supplies itself:

```typescript
constructor(
  private backend: Backend,
  options: Omit<BetaBrowserToolsetOptions, "browserState"> = {}
) {
  super({
    ...options,
    browserState: /* function returning tabs and state_changes */
  });
}
```

Callers then write `MyBrowser(backend, url_policy=url_policy)` or `new MyBrowser(backend, { urlPolicy })`.